**`extract_variables(prompt_template)`**

`extract_variables` is a Python helper defined in the Claude Cookbook notebook "Generate synthetic test data for your prompt template" (August 16, 2024). It takes a prompt template and finds its variables, the placeholders wrapped in double curly braces. The search uses `re.findall` with the pattern `r"{{([^}]+)}}"`, and the captured names are returned as a set.

```python
import re

def extract_variables(prompt_template):
    """Extract variables from a prompt template."""
    pattern = r"{{([^}]+)}}"
    variables = re.findall(pattern, prompt_template)
    return set(variables)
```